Every customer question in an appliance support chat concerns the same dishwasher manual. The developer currently re-encodes that PDF as base64 and packs it into each call to the Claude Messages API, which makes every request bulky.

The Files API on Claude Platform suits this case. It is meant for a PDF that will be used repeatedly, or for avoiding the encoding overhead of base64 data. The manual is uploaded, the upload returns an identifier, and later messages name the file by that identifier in a `document` content block, as in this Python fragment, where `file_upload` is the result of `client.files.upload`:

```python
{"type": "document", "source": {"type": "file", "file_id": file_upload.id}}
```

Platform matters here. On Microsoft Foundry, `file_id` sources need a Hosted on Anthropic deployment. Amazon Bedrock and the Google managed Claude Models on Google Cloud accept only base64 sources for PDFs.